**Q: What's the difference between "Impact Updates" and "Team" when I authorize Find Your Great in Claude?**

They are two of the six scopes, or categories of readable data, that the Find Your Great connector lets you grant to Claude on the consent screen. Impact Updates covers stakeholder updates about your work and the status of those updates. Team covers members, teams and how work connects to business outcomes. The first concerns what is communicated to stakeholders about your work, and the second concerns people, teams and the link between work and business results. Claude's access under both is read-only.